# Troubleshooting: single sign-on to Claude for Government fails

These checks are for tenant administrators whose members can't sign in to Claude for Government through the agency's identity provider.

**The person clicked a tile in Microsoft My Apps, or an admin ran the provider's own sign-in test.**
Neither starting point is supported. Have the person begin in a Claude app, for example **Sign in with your organization** in Claude Desktop, or at the web portal in a browser. Claude for Government redirects them to the provider from there.

**The SAML provider recently rotated its signing certificate.**
Download the provider's new metadata XML, paste it into the **IdP metadata XML** field on the Identity and access page, and click **Update**.

**You aren't sure which provider the SAML connection points to.**
Look at the single sign-on card. With SAML active, it shows the Entity ID and SSO URL extracted from the metadata that was pasted.

**You can't sign in to make the fix.**
No local break-glass account or stored password exists. Primary Owners and tenant administrators can select **Email me a sign-in link** on the web portal's sign-in page to request a single-use link. It signs them in to the web portal without single sign-on, whether or not single sign-on is connected.

**The Check your email page appeared, but no link arrived.**
That page appears whether or not a link is sent, so it confirms nothing. Check the conditions. While the tenant has no verified domain, only tenant administrators can get a link. After a domain is verified, the request must use an address on one of the tenant's verified domains.